**Trimming the tool list for a backup model**

A bike shop's booking agent gives claude-sonnet-5-5 twelve tools. After a refusal, the developer wants to retry on another model with only three of them and a lower output limit.

With fallback credit, the Claude Platform beta in which a retry redeems a refusal's token, the lower limit is fine and the shorter list isn't. The API compares the parsed requests, ignoring key order and whitespace. These fields must match: `system`, `messages`, `tools`, `tool_choice`, `thinking`, `cache_control`, `output_config`, `mcp_servers`, `context_management` and `container`. Limited exceptions exist for `thinking`, `output_config.effort` and `output_config.task_budget`.

The retry is free to change `model`, `max_tokens`, `stop_sequences`, `stream`, `metadata` and `service_tier`. It must remove `fallbacks` if the refused request had it. The agent should resend all twelve tools and edit only `model` and `max_tokens`.